**"Your own OAuth client" in Claude custom connectors**

"Your own OAuth client" lets a custom connector, which links Claude to a remote MCP (Model Context Protocol) server, sign in through an OAuth client that you registered yourself. Use it only when the server's documentation requires that. You enter the client ID, plus the client secret if the server issued one. You also register this redirect URL for the client:

```
https://claude.ai/api/mcp/auth_callback
```

The steps are the same for Pro and Max users and for owners configuring Team or Enterprise connectors.